An automation developer at an insurance broker sees his group-cleanup job stop with HTTP 403 while removing a user, and he wants the alert to say more than the status number.

His job calls Remove RBAC Group Member in the Claude API, `DELETE /v1/organizations/rbac_groups/{rbac_group_id}/members/{user_id}`. The endpoint is part of the RBAC Groups API, which is limited to Claude Enterprise organizations. Among its specific error codes, one carries status 403: `sandbox_egress_restricted`. To see whether that is the code he received, he reads the value of `error.details.error_code` in the response body and compares it with that string. The check matters because the endpoint can also return the Claude API's general HTTP errors. Its other two specific codes, `rbac_group_grants_owner_access` and `rbac_group_owner_access_unconfirmed`, use status 400.